Thirty seconds without interaction turns off the screen of Anthropic's desk pet for Claude, unless an approval prompt is showing, and pressing any button brings it back. The left-hand Power button toggles the screen off by hand with a short press and forces a hard power off when held for roughly 6 seconds. Placing the stick face-down sends the pet into a nap that refills its energy, while shaking the stick leaves it dizzy. This behavior belongs to the claude-desktop-buddy device.